While trying out a preview capability in a warehouse inventory assistant, a Rust developer switches her call to `client.beta().messages()`. She renames her message type to `BetaMessageParam` but leaves her old import of the request params untouched, since the name looks the same.

In the Claude Rust SDK, itself in beta, `client.beta().messages()` takes the types in `anthropic::types::beta::messages`. Most of them carry a `Beta` prefix, which makes the right one easy to spot. `MessageCreateParams` is an exception: the beta version has no prefix. She must import it from the beta module and drop the import from `anthropic::types::messages`.

```rust
use anthropic::types::beta::messages::{BetaMessageParam, MessageCreateParams};

let client = anthropic::Client::from_env()?;
let params = MessageCreateParams::new(
    "claude-opus-5-6",
    [BetaMessageParam::user("Draft a restock reminder for aisle 4.")],
    16000,
);
let message = client.beta().messages().create(params).await?;
```

To use a particular beta feature, she also calls `add_beta()` with its name.